**Leaving room to keep talking**

Yuki designs a recipe-costing editor for restaurant owners. In her sketch of the expanded view, the editor owns every pixel, and a small text box of her own lets owners type "swap butter for oil."

The editor is an MCP App, an interactive interface inside Claude's conversation, and the expanded view is its full screen mode. In full screen, Claude's composer, the chat input where users write messages, can stay visible. Owners can keep talking to the app through Claude there, so the extra text box isn't needed. Chat inputs that replicate Claude's own features are a pattern to avoid in MCP Apps.

Yuki should design the UX to work with the composer present, which includes keeping the editor's interactive controls inside the safe area, the region the chat input doesn't obscure.